**Questions and answers on editing in Claude Docs**

*What kind of formatting can a doc hold?*
A doc in Claude Docs is rich text saved to your Claude account. Headings, tables, and other formatting are supported, and a doc can have more than one tab, like sections of a notebook.

*Can I reach the formatting toolbar without a mouse?*
Yes. Select text and press Cmd+F6 (Ctrl+F6 on Windows) to move focus to the toolbar. The Left and Right arrow keys step through the buttons, Return or Space uses one, and the Down arrow key opens a drop-down such as text style or list type. Pressing Escape or Tab takes you back to the text, and the selection stays.

*Is the toolbar required for something simple like bold?*
It isn't. The usual shortcuts work directly in the text, such as Cmd+B (Ctrl+B on Windows), and a screen reader announces the result.

*Do I have to stop editing while Claude is writing?*
No, nothing is locked while Claude works. Anyone with edit access can type alongside Claude and other people, and changes save automatically and appear right away for everyone who has the doc open.

*How do I ask Claude to change one passage?*
Select the text, leave a comment, and mention @Claude in it. Claude replies in that thread, makes the edit, and explains what it did and why. Comments also serve for leaving notes to your collaborators.

*Where is my doc after I leave the conversation?*
Look in the Artifacts tab, which keeps every doc you create so that you can find it again from any conversation.